**`claude plugin install` as a check for `headersHelper`**

`claude plugin install`, run in a shell, lets a marketplace operator check a plugin entry that sets `headersHelper`, the command that generates headers for an archive download in Claude Code v2.1.238 or later. Pass the entry's `name` and the marketplace's `name`:

```bash
claude plugin install my-plugin@your-marketplace
```

Claude Code shows you the helper command and the archive URL. It downloads the zip after you accept.